**I have a model name, a tool list and three paragraphs of instructions for a Claude agent. How do I lay those out in one Markdown file for `ant apply`?**

Split them at the frontmatter, the block between the `---` lines. Configuration fields such as `name`, `model`, `tools`, `skills` and `multiagent` belong inside it. Your paragraphs go underneath, because the body of the file is the agent's system prompt.

```markdown
---
name: Code reviewer
model: claude-opus-5-6
tools:
  - type: agent_toolset_20260401
---

You review pull requests for correctness, security, and readability.
```

Save it under `agents/`, for example as `agents/reviewer.md`. `ant apply` (CLI version 1.30.0 or later) infers from that path that the file describes an agent. Then run `ant apply agents/reviewer.md` from the repository root.